After a refactor, a bakery's nightly job for writing product descriptions crashes with an `IllegalStateException`. The stack trace points at the line that finishes constructing the Claude request, ahead of the call that sends it. The Java code now reads:

```java
MessageCreateParams params = MessageCreateParams.builder()
    .addUserMessage("Describe our rye loaf")
    .model(Model.CLAUDE_OPUS_5_6)
    .build();
```

This is normal behavior in the Anthropic Java SDK. A builder's `build()` method throws `IllegalStateException` when a required body parameter or property was never set, and the refactor dropped `maxTokens`. Putting it back resolves the crash:

```java
MessageCreateParams params = MessageCreateParams.builder()
    .maxTokens(1024L)
    .addUserMessage("Describe our rye loaf")
    .model(Model.CLAUDE_OPUS_5_6)
    .build();
```

Leaving out a required value on purpose is a separate case, handled by passing `JsonMissing.of()` to its builder method. That works for only some required parameters.